**I'm nervous. I'm signed in to my Claude Team account, I chose "Start fresh," and the last button says "Delete account." Will that wipe out my work account?**

Your organization account isn't affected. "Delete account" is the final step of closing your personal Claude account through Settings > Account > Close your personal account, a flow you run from a Team or Enterprise organization account. After choosing "Start fresh" and then "Download your data" or "Delete your data," you confirm and click "Delete account." The account that closes is the personal one on the same email address. Be sure before you click, though: closing it can't be undone, and none of its work moves into the organization.